**Q: Two oddities with Claude Code `Notification` hooks in my terminal: some never fire while I'm working, and once I got an alert for a permission request that wasn't visible yet. Bugs?**

Both are expected. Four types share their timing with desktop notifications: `permission_prompt`, `idle_prompt`, `elicitation_dialog`, and `elicitation_url_dialog`. In terminal sessions they therefore fire only when you appear to be away, which is why steady typing keeps them quiet.

The early alert comes from stacked dialogs. When a permission request or an MCP elicitation arrives while another dialog is on screen, it keeps the usual six-second timing, counted from the moment it arrives. Its notification can reach you while the request is still waiting behind the dialog that's open.